**A teammate insists that an outcome can only be sent to a Claude Managed Agents session that already exists. Is she right?**

She is describing one of two routes. In Claude Managed Agents (beta), an outcome is the target result that the agent iterates toward, and you start it with a `user.define_outcome` event. The two-step route creates the session first and then delivers the event, which in Python goes through `client.beta.sessions.events.send`.

The one-call route places a single `user.define_outcome` event in the `initial_events` field of the session create request. That request creates the session and starts work toward the outcome together. The field's spelling depends on the SDK language: Java and PHP use `initialEvents`, while C# and Go use `InitialEvents`.